Update Project Tags is a beta Claude API endpoint that sets or removes a project's tags. It works by merging: the changes in the request are combined with the tags that the project already has. Values for keys that the request does not name are kept. The call is a POST to the `/tags` path of the project given by `{claude_project_id}`, and it is documented in the Apps section of the organization reference.

```
POST /v1/organizations/apps/projects/{claude_project_id}/tags
```